Kwame just got access to a team dev box and wants Claude Desktop to work on it, but he has clicked around the app without finding anywhere to enter a server address.

He needs to add an SSH connection, which lets Claude Code run on a remote machine while he works in Desktop. The entry point is the environment selector in the **Code** tab, the control whose tooltip reads **Runs on** or **Environment**. He opens it and selects **Add SSH connection**. If that item isn't listed, he opens the **Other machines** submenu first.

Sometimes the selector itself is hidden. In that case Kwame opens the folder menu, which is the first control under the prompt box, and then its **Environments** submenu. He should add only machines that he trusts.